A consultant named Henrik inherits unfamiliar repositories every few weeks. He wants one terminal command that asks Claude for an overview of the code without opening an interactive chat, and he wants it to start quickly.

Claude Code's non-interactive mode, `claude -p`, combined with the `--bare` flag, does this:

```
claude -p "summarize this codebase" \
    --output-format=stream-json \
    --verbose \
    --bare
```

The quoted text is the prompt, `--output-format=stream-json` selects the output format, and `--verbose` is passed alongside it. The last flag, `--bare`, supplies the speed: startup is roughly 10× faster than the default, in which `claude -p` searches for local `CLAUDE.md` files, settings and MCPs (servers that link Claude to outside tools). If Henrik needs particular instructions or tools for the run, he specifies them explicitly with flags such as `--system-prompt`, `--mcp-config` and `--settings`.